The operations director of a regional utility wants customers to reschedule service visits online, but every proposal stalls on a decades-old back-office system. She asks what replacing old code would actually buy her, and where a team could start.

Anthropic's Code Modernization Playbook answers in its chapter "Real-world code modernization use cases." It says code modernization removes the technical barriers that prevent organizations from implementing innovative customer experiences and operational improvements. It then presents four use cases that teams can apply with agentic coding tools like Claude Code:

- language migration, such as C to Java
- platform modernization, such as scheduled scripts to serverless functions
- architecture transformation, from a monolith to microservices
- integration modernization

The director can ask her engineers which of the four describes the barrier in front of the rescheduling project.